Priya does part-time operations work for a catering firm that keeps its deals in HubSpot. She knows the system's internal property names and wants to match them against what an automated review would read.

The `crm-autopilot` skill in Anthropic's small-business plugin writes its deal cleanup checklist in HubSpot's field names. Each of the seven checks maps to one place on the deal:

| Check | HubSpot field |
|---|---|
| Last activity | `notes_last_updated` |
| Next step | `hs_next_step` |
| Stage | `dealstage` |
| Close date | `closedate` |
| Amount | `amount` |
| Associated contacts | deal associations |
| Notes | notes on the deal |

The first five are named fields. The last two are read from the contacts associated with the deal and the notes attached to it. Salesforce users get the same checks, run against fields on the `Opportunity` object.